Security on Anthropic's websites is the stated purpose of four cookies that Anthropic sets as a first party; as necessary cookies, visitors cannot decline them. On claude.ai alone, a 1-year cookie is named `cai_touch`. A 10-month cookie shared by claude.ai and console.anthropic.com is `anthropic-device-id`. Two more span anthropic.com and claude.ai: the 1-year `anthropic-consent-preferences` and the 13-month `__ssid`.